**Q: My MCP client just received a notification from the server. What should I send back to acknowledge it?**

Send nothing. In the Model Context Protocol (MCP) specification 2026-07-28, a notification is a one-way JSON-RPC 2.0 message, and the receiver MUST NOT send a response to it. That rule covers a success acknowledgement as much as an error reply.

Notifications travel in both directions: a client can send one to a server, and a server can send one to a client. The ban on responding applies to whichever side receives the message. Requests work differently. A client sends a request to the server to start an operation, and the server replies with a response that holds either a result or an error.